**Inventory your customizations before upgrading**

List what your self-hosted Claude Managed Agents deployment uses beyond a plain install. On Docker Compose, check for agent identity and for a database role dedicated to migrations. On Kubernetes, check for that same role, a custom sandbox image, the Files API and the egress gateway. A single match is enough to add work to the upgrade's preparation, and that work is described under "Customized deployments."